Short verdicts come back from a spreadsheet-formula checker built on the Claude API, but most of its output tokens go to the model's reasoning beforehand. A teammate proposes turning reasoning off in every request, or else capping the response length hard.

The lever for shorter reasoning is the effort parameter, `output_config.effort`, on models that expose it. A low `max_tokens` does not help: the model never sees it, and hitting it only truncates the response. Switching thinking off unchecked is risky too, since some current Claude models reject a disabled or budgeted `thinking` configuration with a 400 error. What the target model supports has to be confirmed before any `thinking` change.

Effort trades capability for cost, so the team should test lower levels on its evaluation set, using only levels the model accepts with the `thinking` setting being sent.